"Deepgram <> Claude Cookbooks" is the title of the Deepgram section in the Claude Cookbooks, the GitHub repository anthropics/claude-cookbooks. It sits at the path third_party/Deepgram, among the repository's third-party material. The Claude Cookbooks as a whole provide code and guides designed to help developers build with Claude, and this folder is the part devoted to Deepgram, a company that provides speech and language capabilities.